To print the ID of every bucket that one customer has registered for Enterprise Frontier Safeguards (EFS), a Python program puts the customer's user profile ID in a list, sends it as a filter, and loops over what comes back, reading `storage.id` from each item:

```python
client = anthropic.Anthropic()

storages = client.beta.organization.external_storage.list(
    user_profile_ids=["uprof_011CZkZCu8hGbp5mYRQgUmz9"],
)

for storage in storages:
    print(storage.id)
```

Because the Claude Admin API calls these buckets External Storage, the Python SDK method is `client.beta.organization.external_storage.list`, found in the `beta` namespace.